`setup.skip: false` lets an Argo CD full sync run the setup component of the Claude Enterprise MCP tunnel stack. With your own certificate authority (CA), run one full sync with that value in each of four cases, then set it back to `true`. The cases are a new CA (at the sync that replaces it), a new cluster, the loss of the Secret that the component created, and a new tunnel ID or domain (at the sync that corrects a wrong one).

```yaml
setup:
  skip: false
```